**I capped `ant models list` with `--max-items 3` at my prompt and the cap had no effect. Bug?**

Probably not. At a terminal with no `--format`, the Anthropic CLI (`ant`) shows list commands in `explore`, its interactive TUI. On lists and streams, `explore` ignores three flags: `--transform`, `-r` and `--max-items`. Your cap was most likely dropped for that reason, and a GJSON path or `-r` would have been dropped the same way.

For a list, add `--format json` so that `explore` doesn't open:

```sh
ant models list --max-items 3 --format json
```

The same symptom on a `stream` command points to `explore` as well. Before `ant` 2.17.0, streams opened it automatically at a terminal when `--format` was absent.